A new hire at a bike-rental company inherits a self-hosted Claude Managed Agents server that runs the fleet-scheduling agent. Agents and sessions work through the company's code, but the server's console, which colleagues remember using, is not available.

The setting to check is `console.serve` (environment variable `CMA_CONSOLE__SERVE`). It controls whether the server serves the console on your server, and its default is `true`. A previous operator had set it to `false` in the settings file. Removing the entry or setting it to `true` brings the console back:

```yaml
console:
  serve: true
```

On Docker Compose, the file is `compose.config.yaml`. The developer runs `docker compose restart cma-server` from the file's directory and checks that `docker compose ps cma-server` shows `healthy`, since the restart succeeds even if the server can't start. On Kubernetes, the same YAML belongs in the server Helm chart's `server.config` value.